**Which side adapts: the eval or the project?**

The eval adapts. A builder adding an eval to a Claude application reads how the code is already organized and slots the test inputs, runner and grader into that structure. The user is never told to take on an eval framework, move directories around, or express examples in a prescribed schema. Reversing the direction, so that the project must change to suit the eval, is the failure mode called "mandating a format."